**Q: `needs_review` in tabular-review. Meaning?**

In the tabular-review skill of the corporate-legal plugin (Anthropic's claude-for-legal repository), `needs_review` is the cell state for when Claude found something but a human must make the call. The skill names three situations for it: an edge case, unusual drafting, or an answer that depends on a judgment the schema doesn't capture. The schema is the typed list of columns that the review answers for each document. `needs_review` is one of three states used when no positive answer can be given. The other two are `not_present`, for a clause that is not in the document, and `unclear`, for text that can't be classified confidently.